**Safari version conditions in the Zoom Meeting SDK for Web**

Safari supports Gallery View and screen share sending in the Zoom Meeting SDK for Web, but with version conditions. Gallery View, which shows 25 videos, requires Safari 17.0+, macOS Sonoma and SDK v2.18.0+. Sending a screen share is supported in Component View, while Client View requires Safari 17+ with macOS 14 Sonoma+. Both conditions are footnotes to the feature matrix in the browser support reference of the partner-built Zoom plugin for Claude, in the anthropics/knowledge-work-plugins repository.